`prefix_diff.py`, a helper script in the preserved-thinking migration workflow for the Claude API, can check the turns kept after on-demand compaction (beta `compact-2026-09-04`) in one layout only: the `compaction` block as an `assistant` message of its own. The API also accepts the block as the first content block of the first kept message, but the script does not check kept turns in that form. For the comparison with the earlier request, it aligns on a kept thinking block present in both.